`include_archived` is an optional Boolean argument of the `anthropic_beta_agents` data source, which lists Claude Managed Agents agents in the Anthropic Terraform provider (public beta). Setting it to true includes archived agents in the results. It defaults to false. In the returned `items`, each agent's `archived_at` string records when the agent was archived and is null if it is not archived.

```hcl
data "anthropic_beta_agents" "all" {
  include_archived = true
}
```